Status `409` alone does not say why a write to a Claude Managed Agents memory store (public beta) was refused, because two causes share that code. One is an occupied destination: a create call, or an update that renames a file, aimed at a path where a memory already lives. That case is reported as `memory_path_conflict_error`. The other is a stale hash: `memories.update` was sent with a `content_sha256` precondition that no longer matches the stored content. That case is reported as `memory_precondition_failed_error`, and it calls for re-reading the memory before retrying.